**Q: We're on Claude Enterprise but have no Jamf or Intune, and plenty of people use unmanaged laptops. I assumed enforcing Claude Code policy requires MDM. Are we stuck?**

You aren't. Claude Code supports server-managed settings, which need no MDM. An Owner or Primary Owner defines them in the admin console under Organization settings > Claude Code > Managed settings. Each Claude Code client signed in to the organization fetches them automatically at startup, then polls hourly for updates.

This delivery method is meant for organizations without device management infrastructure or with users on unmanaged devices. Keep in mind that the settings arrive only after a user signs in to the organization.